**A four-phase roadmap from prototype to live Claude support chat**

This plan starts from a typical prototype: Python functions that call the Claude API and run inside Streamlit, a Python framework for quick interfaces.

**Phase 1: close functional gaps with the least effort.** If the chatbot is falling short as its job becomes more complex, resist adding layers to the application architecture right away. Optimize the prompts through prompt engineering. Then give Claude additional tools, which can include prompt chains, and see whether the missing functionality appears. Architectural additions come into question after these less exhaustive options have been considered.

**Phase 2: build the API wrapper.** A Streamlit environment is where the prototype's functions can be called, but deployment as a real-time support chatbot requires an API service. Wrap the code in a simple HTTP service that other software can send customer messages to.

**Phase 3: add caching to that service.** The case for it has two parts. Customers can get faster response times, and the application can avoid API calls that it did not need to make.

**Phase 4: build the web interface.** With the wrapper in place, implement the web UI through which customers interact with the Claude-powered agent. User-friendliness is the stated goal for this interface.

Phases 2 and 4 are the two required steps of deployment, and they come in that order: wrapper first, web interface second. Caching is one of the characteristics the service could have, so its place in the schedule is the team's choice.